A fantasy basketball app asks Claude to rank waiver pickups from a season of box scores, hand back a cheat sheet as a file, and adjust the weighting whenever the first ranking looks off. Right now the developer copies Claude's suggested scripts into a terminal, runs them, and pastes the errors back by hand.

The code execution tool on Claude Platform removes that shuttle. It runs Python and Bash code in a sandboxed container, and it is meant for three kinds of work: analyzing data, generating files, and iterating on solutions. The ranking, the cheat sheet and the repeated reweighting map onto those three.

If the same Claude API request also uses a `_20260209` or later version of web search or web fetch, an included code execution tool must be `code_execution_20260120` or later, because the API rejects older versions alongside them.